**What comes back if Claude calls the Workflow tool with an empty task list, or forgets the field entirely?**

An error result comes back, and no subagents start. In Anthropic's Python orchestration mode example for the Claude API, a missing field defaults to an empty list:

```python
output, is_error = run_workflow(
    self.model, block.input.get("subtasks", [])
)
```

`run_workflow`, the fan-out function, first calls `normalize_subtasks`. That helper accepts a real array, an array JSON-encoded as one string, or a newline-separated list. It strips each entry and discards blanks and non-strings. If nothing usable survives, `run_workflow` returns "Workflow error: no usable subtasks were provided." with the error flag set to `True`, and the loop passes that flag along as `is_error` on the `tool_result`.